**"But I already have one called `wait`"**

An escape room's game-master bot has long had its own countdown tool, named `wait`, for pacing hints. When the developer starts reporting slow puzzle-reset jobs with `status: "running"`, the Messages API returns `a request with a running or late result needs an entry for the wait tool`. The developer looks at `tools`, sees `wait`, and is confused.

The name alone isn't enough: a custom tool called `wait` doesn't count as the wait tool that async tools require. Whenever `messages` hold a running result or a late result (a further result for a call already answered), `tools` needs the real entry. Fix it in order. First rename the countdown tool, for example to `hint_countdown`, and change its earlier calls in `messages` to match. Then declare the wait tool in `tools`.